A single list of eighteen models covers both Microsoft Foundry (hosted on Anthropic) and Claude Models on Google Cloud (Anthropic managed) when you want Claude to run your tools from a script in a code execution container. It holds Claude Haiku 5.5; Claude Sonnet 4.6, 5, 5.5 and 5.6; Claude Opus 4.5, 4.6, 4.7, 4.8, 5, 5.5 and 5.6; Claude Mythos 5, 5.1 and 5.2; and Claude Fable 5, 5.1 and 5.2. The feature is programmatic tool calling, available on both platforms through the Messages API.